**I deleted an API key from our Claude Tag Bundle, so that key is dead now, isn't it?**

Not at the service that issued it. Delete Bundle Credential in the beta Claude Tag API does not revoke the secret there, so revoking it is a separate step on the service's side.

```
DELETE /v1/organizations/claude_tag/bundles/{bundle_id}/credentials/{credential_id}
```

What the call does is delete the credential from the Bundle together with the access to hosts that it gave. Claude Tag stops sending the credential within about a minute, so the cutoff is not necessarily instant. The deletion cannot be undone.